Which of her library system's models can pause to reason after each catalog search? Bettina needs the answer before assigning models to an acquisitions agent that sets a fixed reasoning allowance.

That allowance is extended thinking (thinking type `"enabled"`, deprecated), and reasoning between tool calls is interleaving. It takes the `interleaved-thinking-2025-05-14` beta, which behaves like this:

| Model | Result of sending the beta |
| --- | --- |
| Claude Opus 4.5, Claude Haiku 4.5, Claude Sonnet 4.5, Claude Opus 4.1, Claude Opus 4, Claude Sonnet 4 | Interleaves |
| Claude Sonnet 4.6 | Interleaves, but this use is deprecated |
| Claude Opus 4.6 | No effect |

For Claude Sonnet 4.6, Bettina should choose adaptive thinking, the replacement. On Claude Opus 4.6 she has to choose it, because adaptive thinking is the only kind that interleaves on that model.